**Q: A lot of people who email me sign off with just a first name. If I use crm-autopilot with Salesforce, I'm guessing it fills in some made-up surname so the contact can be saved?**

It is told not to. Salesforce does require `LastName` on a Contact, so the field cannot be left empty when the record is created. The `crm-autopilot` skill, part of Anthropic's small-business plugin, instructs Claude to take the last name from the email signature or the calendar invite. When neither gives one, the instruction is to ask the business owner before creating the contact, and the skill's wording is "do not invent one."